**My company manages our Claude Code setup. I tried adding another model to `availableModels` in my own settings file, but it seems to have no effect. Did I do something wrong?**

Probably not; check whether your organization defines that list. When the managed settings that apply to you (the settings your organization deploys) define `availableModels`, Claude Code ignores any entries you add in user, project, or local settings. Editing `~/.claude/settings.json`, `.claude/settings.json`, or `.claude/settings.local.json` won't extend it, even though ordinary list keys such as `permissions.allow` do combine across files.

Run `/status` to see whether managed settings are in effect. One exception exists: some apps that embed Claude Code can supply their own model list instead.